**What a client can tell a Managed Agents session on Amazon Bedrock**

A client can do six things through a single endpoint on Amazon Bedrock. It can send the session a user message, pause the agent with an interrupt, approve or refuse a tool execution request, report what a custom tool returned, add a system message, or reply to an MCP elicitation. Each action is a kind of event, and all six kinds go into the `events` array of Send Events, the beta Managed Agents endpoint at `POST /anthropic/v1/sessions/{session_id}/events`.